The troubleshooting reference of the nextflow-development skill, part of the bio-research plugin in Anthropic's knowledge-work-plugins repository, ends with three ordered steps for getting help with an nf-core pipeline. The first is to check `.nextflow.log` for error details. The second is to search the nf-core Slack, linked at https://nf-co.re/join. The third is to open an issue on GitHub at `https://github.com/nf-core/<pipeline>/issues`.